The Android Video SDK versioning reference in the partner-built Zoom plugin for Claude includes a caution about crawled documentation. A crawl, meaning an automated collection of the docs subpages, may miss dynamic pages. For that reason the reference tells developers to confirm details against the official docs at build time.